Priya runs IT for an engineering firm whose staff use Claude Desktop on a third-party (3P) deployment. Engineers have connected many MCP servers, and the descriptions of all those tools take up room in each conversation before any real work starts. Her workaround has been asking people to switch off the servers they aren't using that day.

The setting she wants is the managed-configuration key `toolSearchEnabled`, shown in the app as "Enable tool search". It is a boolean, available since Claude Desktop 1.21459.0. With tool search on, Claude loads an MCP tool's definition only when it needs that tool, which saves context.

```json
{ "toolSearchEnabled": true }
```

Priya should check her connection type first. The key does nothing on the Claude API, and it does nothing on Vertex AI, Bedrock or Bedrock Mantle when no base URL is set.